**Can IT push the Claude desktop app to managed machines?**

*We've got a mix of Windows laptops and Macs. I'd rather not ask every employee to install and configure things by hand, and I want some say over which extensions get used. Possible?*

Yes. Claude Desktop supports enterprise deployment on both Windows and macOS via MDM (mobile device management), so IT can roll it out centrally. Two further capabilities address your other concerns. Managed configuration lets the organization handle the app's configuration, and extension allowlists let you list which extensions are allowed. So for a mixed Windows and Mac fleet, the plan is to deploy Claude Desktop through MDM, apply managed configuration, and set an extension allowlist.